`references/directory-checklist.md` is a pre-flight checklist for submitting an MCP app to the connector directory. It comes with the `build-mcp-app` skill in the `mcp-server-dev` plugin (anthropics/claude-plugins-official). The skill's main instructions cite this file where they state that submission requires OAuth or authless (`none`) authentication, tool `annotations` and 3–5 PNG screenshots.